Every few weeks, the maintainer of a board-game rules wiki pastes a fresh secret into the repository settings so that the GitHub Actions job that proofreads new articles can keep calling Claude. She wants credentials that expire by themselves.

Workload Identity Federation (WIF) on Claude Platform gives CI jobs short-lived credentials through an exchange:

1. The workflow run requests a signed identity token from GitHub's issuer, `https://token.actions.githubusercontent.com`.
2. The workflow trades that token for a short-lived Anthropic access token.
3. The job calls the Claude API with the access token.

The GitHub token proves which repository and trigger the run came from, and the Anthropic access token is what the Claude API calls carry. A federation rule, created in her Anthropic organization, matches claims such as `sub`, `repository_owner` and `ref` to decide which runs may make the exchange.